Having spent an hour clicking through the Claude Console, a front-end developer still can't find a switch that lets his office trivia page call Claude from the browser. The page already sends `anthropic-dangerous-direct-browser-access: true`, the header that the Claude API requires on direct browser (CORS) requests, yet every call is refused.

The switch doesn't exist. Some organization and workspace settings block browser requests even when that header is present. They include legacy zero data retention (Legacy ZDR) and HIPAA readiness, and no Claude Console setting overrides the block. A blocked request gets a 401 `authentication_error` whose message begins `CORS requests are not allowed for this Organization`.

The block applies only to requests with an `Origin` header, which server-side HTTP clients normally don't add. The trivia page can call a back end that holds the credential and creates its own request to the Claude API.